An application on the Claude API may serve several kinds of traffic, and each kind can be sent to its own Claude model. What it should avoid is swapping models once a conversation is under way. If one turn needs more or less work than the others, changing the effort level (how many tokens the model spends) handles that. The rule is to vary effort inside a conversation and choose the model per conversation.